A logistics engineer runs an agent that clicks through a carrier's booking portal for hours. He wants to know where in each request to mark content for reuse so that repeated input costs less.

For computer use agents, Anthropic's May 13, 2026 article "Best practices for computer and browser use with Claude" recommends splitting the Claude API's four prompt cache breakpoints. One goes on the system prompt or trailing tool definitions, a prefix that rarely changes within a session. Up to three more go on the most recent tool results, because recent history is where invalidation risk is highest and where savings compound over long sessions. Those recent breakpoints advance every turn. Before placing the new ones, the engineer's code must clear the previous iteration's breakpoints; otherwise it overruns the four-breakpoint limit.